The Claude Console might ask a question about your end users during Enterprise Frontier Safeguards (EFS) setup on Claude Platform. This can happen at two moments: when you create a workspace with EFS on, or when you turn on EFS for a workspace. For an application that has no approved user profile yet, whether the Console asked determines the next step toward a whole-application user profile.